# When a second model enters a Claude request

A task on Claude Platform does not always stay with one model. A second model can be brought in for advice, or it can take over after a refusal.

The first arrangement is the advisor tool. A faster model, called the executor, does the generation. Mid-generation, it can consult a more capable model, called the advisor, for a plan or a course correction.

The second arrangement starts with a classifier refusal. Safety classifiers on some Claude models can decline a request, and that decline arrives as a normal response instead of an error. The refused request can then go to a fallback model by either of two routes. An application that uses an Anthropic SDK can add client-side fallback, a middleware that retries on the fallback models the developer lists. Alternatively, server-side fallback lets the API carry out the retry within the same call, so the caller receives a single response.

Fallback credit covers the billing of such a retry. A refused request that is retried on another model is billed as if the conversation had been on that model from the start, which means the prompt-cache write is not paid twice. A prompt-cache write is the charge for storing a prompt prefix so that later requests can reuse it.

Code that involves several models also needs to know what each one supports. The Models API answers that programmatically: for every available model it returns `max_input_tokens`, `max_tokens` and a `capabilities` object.